# Worked example: moving a Claude Mythos 5.2 agent to AWS

A research agent calls Claude Mythos 5.2 on the Claude API. Its sessions grow long, so it uses compaction and preserved thinking, the Messages API beta in which the API summarizes older messages and the thinking blocks in the turns kept after the summary can remain valid. The team plans to run the agent on AWS and needs to know whether the feature comes along.

**Step 1: check the current model.** Claude Mythos 5.2, like Claude Mythos 5.1, has this beta only on the Claude API, Claude Models on Google Cloud (Google managed) and Microsoft Foundry (hosted on Anthropic). It is absent from both AWS routes and from Microsoft Foundry (hosted on Azure). Keeping the feature on AWS therefore means changing models.

**Step 2: list the candidates on Claude Platform on AWS.** Seven models have the beta there: Claude Fable 5.2, Claude Fable 5.1, Claude Opus 5.6, Claude Opus 5.5, Claude Sonnet 5.6, Claude Sonnet 5.5 and Claude Haiku 5.5. No Mythos model appears.

**Step 3: list the candidates on Amazon Bedrock.** Only four qualify: Claude Fable 5.1, Claude Opus 5.5, Claude Sonnet 5.5 and Claude Haiku 5.5.

**Step 4: subtract.** Three models separate the two routes. Claude Fable 5.2, Claude Opus 5.6 and Claude Sonnet 5.6 are supported on Claude Platform on AWS and unlisted on Amazon Bedrock.

**Result.** The outcome depends on the replacement the team picks:

| Replacement model | AWS routes with the beta |
| --- | --- |
| Claude Fable 5.2 | Claude Platform on AWS only |
| Claude Opus 5.6 | Claude Platform on AWS only |
| Claude Fable 5.1 | Either route |
| Claude Opus 5.5 | Either route |

If the agent must stay on Claude Mythos 5.2 with this feature, it stays off both AWS routes.